Filtering permission waits or tool run times by tool name can be done on the child spans themselves once Claude Code is at v2.1.346 or later. From that version, the parent `claude_code.tool` span's `tool_name` and `tool_name_safe` values are also present on `claude_code.tool.execution` and on `claude_code.tool.blocked_on_user`. The latter additionally gains the parent's `tool_use_id` and `gen_ai.tool.call.id`. These spans are part of Claude Code's OpenTelemetry tracing, which is in beta.